Wanting the best possible answers, Tomás set Claude Code to its top thinking level weeks ago and never changed it back. He maintains a recipe website, and now even small template fixes seem slow and expensive without being noticeably better.

What he set is the `max` level of effort, the Claude Code setting for how long Claude thinks. On ordinary tasks `max` tends to overthink, so the answer costs more and may be no better than `high` would have produced. Tomás can step down in the session with `/effort high`. On most plans and providers the default Opus runs at `medium`, which is plenty for clearly scoped feature work.

The `max` level is worth saving for a hard problem that he wants Claude to work through without him, such as hunting for a security vulnerability in the site's login code.